Spend by project is a beta feature for eligible Claude Enterprise organizations. It lets them add project tags, such as a WBS code or a client-matter number, and view spend by tag under Organization settings > Usage > Spend by project. Four limits apply: tags only work inside projects, not every Claude product is covered, tag names and values are visible to all users in the organization, and the amounts may not match the invoice.